**Backlog tickets: porting a Claude Opus 4.1 chart reader to Claude Opus 5.6**

The service sends chart images to the Messages API and calls tools. These tickets cover part of the port.

**Ticket 1: Survey the breakage.** Get a list of problems without touching the code:

```text
/claude-api list what breaks moving to claude-opus-5-6. Don’t edit code.
```

**Ticket 2: Resize limits and estimates.** Claude Opus 5.6 costs less per token than Claude Opus 4.1, but identical text can take more tokens. Allow for the higher counts wherever we cap or forecast usage.

**Ticket 3: Recheck image handling.** Because we send images, both costs and coordinates need a fresh look.

**Ticket 4: Drop forced status messages.** Progress updates take their place. Tickets 2 to 4 exist because we start from Claude Opus 4.1. Claude Opus 4.5 and 4.6 share them, and newer starting models skip them.

**Ticket 5: Audit tool input parsing.** Code written for Claude Opus 4.1 or 4.5 needs a check of how it reads the input of a tool call.

**Ticket 6: Prune beta headers.** Delete the ones that Claude Opus 5.6 doesn't need. This cleanup belongs to code from Claude Opus 4.7, 4.6, 4.5 and 4.1.

**Ticket 7: Capacity.** We hold a Priority Tier commitment, so we plan Claude Opus 5.6 capacity without Priority Tier, as committed customers on Claude Opus 4.8, 4.7, 4.6 and 4.5 also must.

**Ticket 8: Development run.** This ticket blocks the production switch. The migrated service is tested in a development environment before live traffic reaches Claude Opus 5.6.